Working alone on a mobile game's backend, Aisha has no colleague to look over a change before she commits. She considered copying Claude Code's edits into a brand-new chat just to get an opinion from something that hadn't helped write them.

Claude Code has that second reviewer built in:

```
/code-review
```

A long session carries everything it has read and decided, and that history is what a reviewer shouldn't have. `/code-review` examines the change in a clean context, with none of her session's history, and reports what it finds. It edits nothing unless Aisha asks, so she can read the findings and decide which ones to act on. The review counts against her usage like any other task, which makes it best suited to changes that deserve a second look.